**Q: Adding type hints to a wrapper library that supports both sync and async callers. For raw-response calls in the Anthropic Python SDK, can I annotate both paths with `httpx2.Response`?**

No, because neither path returns that type directly. Methods called through `.with_raw_response` on the synchronous `Anthropic` client return an `APIResponse`, and the `httpx2.Response` sits in its `.http_response` attribute. The `AsyncAnthropic` client returns a different class, `AsyncAPIResponse`.

Your two paths also differ in how they read the result. On `AsyncAPIResponse`, four methods must be awaited: `.parse()`, `.read()`, `.text()`, and `.json()`.

```python
from anthropic import AsyncAnthropic

client = AsyncAnthropic()


async def main() -> None:
    response = await client.messages.with_raw_response.create(
        max_tokens=1024,
        messages=[{"role": "user", "content": "Hello, Claude"}],
        model="claude-opus-5-6",
    )
    message = await response.parse()
    print(message.content)
```